**One long conversation or a bundle of chats: which ID applies?**

Look at how the claude.ai project is organized. If Claude coordinates related work inside a single ongoing conversation, the project belongs to the new projects experience and has a `chan_` ID. If it gathers separate chats, it's a classic project with a `claude_proj_` ID. A Claude Enterprise organization can label either kind with project tags such as `team` set to `people`. The beta Admin API calls take both ID forms in the same place, so wherever an example passes a `claude_proj_` ID, a `chan_` ID can be sent instead.